**Um, Claude Code says "terminal host process died" on a background session I'd been working with for hours. What is a terminal host, and have I lost the conversation?**

Your conversation is saved. Every Claude Code background session has a terminal, and that terminal runs in a host process under the background service. The error means the host process died while the service still held its connection to it, which left the session unreachable.

To get back in, press `Enter` on the failed row in agent view. The session restarts on a fresh host process and the conversation resumes. A row that runs a shell command is different: its output is gone, and Claude Code doesn't rerun the command.